**A colleague insists that classifier refusals are only a Fable and Mythos thing, so our Opus and Sonnet calls on the Claude API can skip the check. True?**

Your colleague has half of the list. For the Messages API on the Claude API, classifier refusals have the status Available on twelve models:

- Claude Fable 5.2, Claude Fable 5.1 and Claude Fable 5
- Claude Mythos 5.2, Claude Mythos 5.1 and Claude Mythos 5
- Claude Opus 5.6, Claude Opus 5.5 and Claude Opus 5
- Claude Sonnet 5.6 and Claude Sonnet 5.5
- Claude Haiku 5.5

Any of them can return an HTTP 200 response with `stop_reason` set to `refusal`, which means that a safety classifier declined the request. Keep the check on your Opus and Sonnet calls. This list belongs to the Claude API; other platforms, such as Amazon Bedrock, have their own model lists.